The quick start path of the cold-start-interview skill, in the `product-legal` plugin of Anthropic's claude-for-legal repository, tells Claude to ask only Part 0 (role, practice setting, integrations) and product area. Everything else is written to the config with `[DEFAULT]` markers, including the launch review framework, risk calibration and marketing claims posture. Afterward the user can run the whole interview or redo a single part:

```
/product-legal:cold-start-interview --full
```

```
/product-legal:cold-start-interview --redo <section>
```